**Q: Bucket attached yesterday, key not yet. Did I miss my chance to add the customer's key, and can QA start poking at the workspace meanwhile?**

You haven't missed it, but QA has to wait. For a customer who uses a key with Enterprise Frontier Safeguards (EFS), the key can be attached to their linked workspace in either of two places: the Admin API request that attaches the bucket, or a later request. You're simply taking the second route. The restriction is on traffic: until the key is attached, send no request at all through that workspace. Test requests are not exempt, so hold QA's checks until the key is in place.